`inline`, `discovery` and `explicit_url` are the modes in which a Workload Identity Federation issuer supplies its JSON Web Key Set (JWKS) to Anthropic, and the mode decides how to fix a key-related `401 authentication_error`. That error arises when the JWKS fetch failed, the JWKS is stale, or the JWT was signed with a key absent from the JWKS. For `inline`, update the issuer with the rotated keys. For `discovery` and `explicit_url`, confirm that the JWKS endpoint is reachable on port 443.